**Can an organization's plugin mods run last in Claude Code, after whatever users install? And if the same plugin is in both ordering lists, does it run at both ends?**

For running last, list the plugin in `appendPlugins`. That setting names the managed plugins whose mods run after every mod a user installs, in the order given:

```json
{
  "enabledPlugins": { "acme-audit@acme-tools": true },
  "appendPlugins": ["acme-audit@acme-tools"]
}
```

As for the overlap, the companion key `prependPlugins` lists managed plugins whose mods run before user-installed mods, and it wins. An id that appears in both `prependPlugins` and `appendPlugins` is prepended. To have a plugin's mods run after users' mods, leave its id out of `prependPlugins`. In managed settings, Claude Code skips an id whose plugin doesn't count as your organization's.